Tomás, a platform engineer at a game studio, put his telemetry variables and the key that supplies their credentials into the laptops' MDM policy. Once the company saved a Claude Code configuration in the claude.ai console, none of those variables took effect, although the console sets no telemetry at all.

The cause is the `otelHeadersHelper` credential key. In Claude Code v2.1.223 or later, telemetry variables such as the `OTEL_EXPORTER_OTLP_*` keys travel as one unit, and a managed source that delivers `otelHeadersHelper` claims that unit. It supplies the variables only when it is the selected source. A non-selected source that delivers the key contributes none of them and still blocks lower sources from filling them in.

Here server-managed settings (Team and Enterprise plans) are selected. Tomás can ask an Owner to place the helper and the telemetry variables there, and confirm the active source with `/status`.